Two teams at a language-learning company use the Claude API. The first has a grammar tutor with a scored set of test conversations and wants the score higher. The second has just prototyped a pronunciation-tips chatbot and judges it by trying a few questions by hand.

Only the first team is ready for `/claude-api hillclimb`. Hill-climbing on an eval, meaning repeated rounds of running a fixed scored test, reading failures and changing the code, picks up where eval-building leaves off. It assumes the developer already has a way to measure the app and now wants to move a number.

The tutor team can start the loop, since their eval gives a starting score to compare each round against. The chatbot team needs to build an eval first. Without a fixed measurement, they have no score to rerun and no failures to read systematically.